An empty API key or authentication token was accepted as the credential by `fromEnv()` in Anthropic Java SDK v2. In v3 such a value is regarded as not set, so the lookup for a Claude API credential does not stop on it. The rule covers environment variables and also the two system properties that `fromEnv()` counts as environment, `anthropic.apiKey` and `anthropic.authToken`.